Hana leads a small team two days from a release, and she wants advice on improving their Claude Code setup without anything in the repository changing underneath them.

The `claude-automation-recommender` skill, from the claude-code-setup plugin in Anthropic's anthropics/claude-plugins-official repository, suits that constraint because it is read-only. It analyzes the codebase and outputs recommendations, and in its own words, "It does NOT create or modify any files." Running it leaves Hana with a report to read, while the project's files stay as they were.

Putting a recommendation into practice is a separate step. Users either implement the recommendations themselves or ask Claude separately to help build them. Hana can therefore collect the advice now and, after the release, set up the automations by hand or make a new request to Claude for help with one.